The `messages` list that returns Claude API bash tool output continues the same conversation: the original user message, the assistant turn with its `tool_use` block, and a `user` turn with the matching `tool_result`. Keep `tools` unchanged. Claude then requests another command in the same session or completes its answer. Repeat while `stop_reason` is `tool_use`. In Python:

```python
response = client.messages.create(
    model="claude-opus-5-6",
    max_tokens=1024,
    tools=[{"type": "bash_20250124", "name": "bash"}],
    messages=[
        {"role": "user", "content": "List all Python files in the current directory."},
        {"role": "assistant", "content": [
            {"type": "tool_use", "id": "toolu_01A09q90qw90lq917835lq9",
             "name": "bash", "input": {"command": "ls *.py"}}]},
        {"role": "user", "content": [
            {"type": "tool_result", "tool_use_id": "toolu_01A09q90qw90lq917835lq9",
             "content": "analysis.py\nprocess_data.py\n"}]},
    ],
)
```